**The connection died halfway through a structured response**

Your agent was streaming a turn on a Claude message thread (beta), with a strict tool or a JSON output format in the request, and the connection broke. Whatever tool calls arrived must not be executed, and the existing thread should be abandoned. Rebuild from your own copy of the conversation: stop at the last message you sent, leave the partial response out, and submit it as a create request. This is the same recovery used for a schema mismatch such as `schema_enforcement_failed`.